Keep-alive traffic, meaning extra requests sent during a pause to refresh the 5-minute prompt cache, loses to the 1-hour cache duration on Claude Opus 5.5 and Claude Sonnet 5.5 when every turn is preceded by a pause of more than 5 minutes. Anthropic measured the penalty at a few percent with 6-minute pauses and at over 50% with 45-minute pauses. On these two models, choose the 1-hour duration for that pattern, as long as few of the pauses run longer than an hour.